**Python: `workflow_run_id` came back as `None`. Bug?**

It isn't a bug. In Claude Managed Agents (beta), every `workflow_run.*` event includes the ID of its workflow run, a value like `wrun_…`, with one exception. A `workflow_run.error` event has an empty ID when no run was created, so there is nothing to track.

The empty value depends on the SDK language: `None` in Python and Rust, `nil` in Ruby, `Optional.empty()` in Java, `""` in Go, and `null` in the raw JSON. The field name varies as well: `workflowRunId` in Java, `workflowRunID` in PHP, and `WorkflowRunID` in C# and Go. Check for the empty value on `workflow_run.error` before you use the ID as a key.